The developer of a language-tutoring app hears that the `anthropic` Python SDK 1.x changed its HTTP library and fears that every call site needs rework. His client setup is short:

```python
from anthropic import Anthropic

client = Anthropic(timeout=30.0, max_retries=3)
```

This code needs no change. Version 1.x moved from `httpx` to `httpx2`, an API-compatible, maintained fork with the same classes and the same behaviour. The switch matters only where an `httpx` object crosses the SDK boundary, either handed to the SDK or received from it. Plain values such as `timeout=30.0` and `max_retries=3` involve no such object.

To see whether any module is affected, he can search for `import httpx` and `from httpx`, then check whether those modules pass objects to the SDK or name the types that come back.